**`validateArchive` and `validateRepository` on `client.organization.pluginMarketplaces`**

`validateArchive` and `validateRepository` are the Anthropic TypeScript SDK's two methods for validating a plugin marketplace. `client.organization.pluginMarketplaces.validateArchive({ ...params })` sends POST /v1/organizations/plugin_marketplaces/validate_archive. `client.organization.pluginMarketplaces.validateRepository({ ...params })` sends POST /v1/organizations/plugin_marketplaces/validate_repository. Whichever is used, the return type is `PluginMarketplaceValidationReport`, and the only argument is a params object.

```ts
await client.organization.pluginMarketplaces.validateArchive({ ...params });    // PluginMarketplaceValidationReport
await client.organization.pluginMarketplaces.validateRepository({ ...params }); // PluginMarketplaceValidationReport
```